CBRNE weapons development, offensive cyberattacks, and imminent threats of violence illustrate what Anthropic calls exigent risk of serious harm. Material reported to NCMEC under 18 U.S.C. § 2258A illustrates a different category, records that Anthropic must retain by law. Either category can result in specific records being preserved under Anthropic-managed encryption, even for a customer who uses customer-managed encryption keys (CMEK).